Claude Models on Google Cloud (Anthropic managed) offers memory stores, the Claude Managed Agents feature for agent memory that lasts across sessions, in beta. The support does not extend to sessions on self-hosted environments. A team planning to run Managed Agents sessions in a self-hosted environment on this platform can't rely on a memory store to pass preferences, conventions or domain context to those sessions.